Clearing every pending call and clearing one thread's calls are separate actions in the TypeScript reference custom tool loop for Claude Managed Agents (beta). The narrow one exists because the stream may report a server-closed subagent call only through its thread's status:

```typescript
function dropThread(threadId: string) {
  for (const call of calls.values()) {
    if (call.session_thread_id === threadId) calls.delete(call.id);
  }
}
```

It fires on `session.thread_status_terminated`, and on `session.thread_status_idle` unless `stop_reason.type` is `"requires_action"`. The broad one, which also ends the turn, applies the same test to `session.status_idle`.